**Q: My understanding is that srt's `filterRequest` is a plain yes/no gate, and that I can adjust the options around it later with `updateConfig`. Is that so?**

Neither part holds. In the Anthropic Sandbox Runtime (srt), `network.filterRequest` is a callback set by library consumers, and its decisions carry more than yes or no. An allow decision may include header edits (`removeHeaders`, `setHeaders`) and an `onResponse` observer. A deny decision may choose its status, which is 403 by default.

The request-rewriting options, such as `network.allowPlaintextHeaderSet` and `network.stripResponseHeaders`, are read when the proxy starts, and `updateConfig` does not change them. That differs from `network.tlsTerminate.maxTunnels` and `handshakeTimeoutMs`, which are read at each CONNECT, so `updateConfig` does change those for later tunnels.